Oliver's company uses Claude through AWS. He copied a command for registering a trace collector that points at `api.anthropic.com` and wonders whether that address applies to his account.

On Claude Platform on AWS, a telemetry destination (an OpenTelemetry endpoint registered for the organization) is created on a regional host instead of `api.anthropic.com`. The POST goes to:

```
https://aws-external-anthropic.$AWS_REGION.api.aws/v1/organizations/telemetry_destinations
```

`$AWS_REGION` is filled in with his region, and the path after the host matches the Claude API path. The JSON body stays the same, for example `{"endpoint_url": "https://gateway.example.com", "workspaces": {"type": "all"}}`. Changing the host alone is not the whole switch: the AWS request is signed with AWS SigV4 credentials rather than an Anthropic API key, and it also sends an `anthropic-workspace-id` header.